While a valve body is being estimated, the model points to a less expensive way to machine it. The shop's general manager asks whether that idea will turn up in the quote the buyer reads.

It will not. Under the rfq-to-quote skill in the Claude for Manufacturing plugin, a cheaper way to make the part goes in `cost_down_proposals` on the internal sheet and never to the customer. The chain ends in two separate delimited documents, and the proposal belongs only in the second:

```
=== CUSTOMER QUOTE — SENDABLE ===
=== END ===

=== INTERNAL COST SHEET — NOT FOR CUSTOMER ===
=== END ===
```

The generated model itself never reaches a customer either.